An organization that wants to change its Claude Code managed settings mode and its RBAC Group order together does not need two separate calls. The beta organization section of the Claude API has an endpoint that changes the mode alone, the order alone, or the two at once, in one atomic write. That endpoint is `POST /v1/organizations/claude_code/managed_settings/configuration`, and its name is Update Claude Code Managed Settings Configuration.